A night-shift nurse opens a rota viewer in Claude with the dark theme on and gets a glaring white panel in the middle of the chat. Its developer, Oluwaseun, had written fixed color values into the stylesheet and only ever looked at it in light mode. His first idea is to write a second set of fixed values.

The rota viewer is an MCP App, an interactive interface inside Claude's conversation, and all of its views must support both light and dark themes. The way to get there is the host's style tokens, which are style values Claude supplies and which adapt automatically to the theme. Colors should never be hardcoded.

Oluwaseun should replace the fixed values with host tokens in every view, then test both light and dark modes.